The founder of a ticketing startup keeps one record per ticket in a smart contract. He has noticed that the contract pays for every place where it keeps data, and he asks his engineer whether that bill can come down.

His engineer points to Solidity Storage Optimizer, part of the Solidity Workbench plugin in the Claude marketplace. According to the plugin's marketplace listing, it "reduces what a contract pays for storage: fewer slots per record, and freed slots reused." A slot here is a 256-bit unit of contract storage.

The listing's claim has two parts. First, each record is made to occupy fewer slots, so a ticket record would take up less paid storage. Second, slots that have been freed are used again. The engineer can find the plugin at claude.com/marketplace/plugins/solidity-workbench, where the listing offers an "Add to Claude" link.